**Q: Our host application connects to lots of MCP servers, and some have many skills. I'm worried about startup turning into one extra request per skill. How many round-trips does skill discovery really cost?**

One paginated pass through `skills/list` per server is enough for the skills it lists. SEP-2640, the MCP Skills Extension proposal (created 2026-04-23), makes every listing entry a complete manifest, with verbatim `frontmatter` and the full `resources` set with digests. After paging through, the host has what it needs to build its skill registry, present a skill for approval, bind that approval to content, and verify every file it reads later. No second round-trip per skill is required. The proposal notes that this matters most for hosts in your position: those connecting to many servers, or to servers with many skills.